**New sessions return 400, yet the ones already running are fine. My main agent has no `ant__` tool. Where else should I look in Claude Managed Agents?**

Check the agents it references. Managed Agents (beta) refuses a new session with a 400 error when a custom tool whose name starts with `ant__` turns up in any of three places: on the session's own agent after any overrides are applied, on an agent in the `predefined_agents` list of `subagents`, or on an agent in the `predefined_agents` list of `workflows`. That list is `predefinedAgents` in Java and PHP and `PredefinedAgents` in C# and Go. Existing sessions aren't affected, which matches what you see. Rename or remove the tool on whichever agent holds it.